**Clearing `linked_organization_spend_limit_reached` in the Claude Console**

Fixing `402 linked_organization_spend_limit_reached` takes a person with the Admin or Billing role in the customer's organization. The Claude API returns it in Claude Platform OAuth linked billing (beta), where that organization pays for your app's requests, and doesn't say which of three causes applies.

| What to check | Action | Where |
| --- | --- | --- |
| Spend cap for your app | Set or raise it | platform.claude.com/keys/linked-platforms |
| Monthly spend limit | Raise it | platform.claude.com/spending/spend-limits |
| Credit balance | Buy credits | platform.claude.com/spending/billing |

Ask them to go through all three.